Dedicated tools give a Claude API agent's harness, the developer code that handles Claude's tool calls, four capabilities over a specific action. Working from the tool's typed arguments, the harness can:

- intercept the action,
- gate it, for example behind user confirmation,
- render it with custom UI,
- audit it.

The same action sent through a bash tool would arrive only as an opaque command string.